**Writing a runbook for self-hosted Claude Managed Agents. Can I put "all access is revoked once the agent is paused" in it?**

No, because three kinds of access outlast the pause:

* Git transfers through the server end within about 10 seconds.
* The egress gateway can send credentials for 1 minute and keep connections for 2 minutes.
* The worker's token can write to memory stores for up to an hour, even after the status reaches `paused`.

For Git and gateway traffic, the runbook should say to stop the sandbox yourself, which ends both sooner. Memory stores need more: complete all the steps for stopping the sandbox, and then audit the memory changes.